Joining a meeting with the Zoom Meeting SDK takes a signed credential, and the partner-built Zoom plugin in anthropics/knowledge-work-plugins creates it on the backend in its Pattern 3 example. The secret comes from the `ZOOM_SDK_SECRET` environment variable, the algorithm is HS256, and the library is `jsrsasign`. The result is a JWT with the header `{ alg: 'HS256', typ: 'JWT' }`, known as the Meeting SDK signature.

```javascript
KJUR.jws.JWS.sign(
  'HS256',
  JSON.stringify(header),
  JSON.stringify(payload),
  process.env.ZOOM_SDK_SECRET
);
```